**Why folder paths and a user name reach the model provider**

When session details such as folder paths and a user name go to the model provider from a Claude Desktop on 3P deployment using Amazon Bedrock Mantle, one cause is a request for review. Sessions ask the provider to look over Claude's actions, and every such request carries a description of the session. An action judged risky in that review is blocked. This is the safety check of Auto mode.